Library internals in the Anthropic C# SDK are parts of the `Anthropic` NuGet package that are technically public but are neither intended nor documented for external use. The SDK's versioning policy lets these internals change in backward-incompatible ways in a minor version. Although the package generally follows SemVer (Semantic Versioning) conventions, application code that depends on such internals can break after a minor upgrade, with no new major version involved.